Late tool addition on the Claude API, meaning an entry appended to `tools` with `defer_loading: true` and announced through a `tool_addition` block in an appended `role: "system"` message (beta `mid-conversation-tool-changes-2026-07-01`), suits two cases. One is a large catalogue that will mostly go unused: tools not yet enabled stay out of `tools` until the turn they become available. The other is a tool that connects later, such as an MCP server, a plugin, or a permission granted mid-session. In both, earlier thinking blocks stay valid on models with preserved thinking, which check those blocks against the conversation as sent (Claude Fable 5.1 and Opus 5.5+, among others).